**An older tunnel release that the repair steps don't cover**

Upgrading from research preview, or getting in touch with the Anthropic account team, is the route for some Claude Enterprise MCP tunnels that need a setup repair. It applies when two things are true. The tunnel's page in claude.ai marks it as research preview, by showing **Beta token** or a **Beta** badge or by lacking **Connect tokens**, and the install is on a release before 3.0.0. From release 3.0.0 onward, a research preview tunnel can use the setup repair instructions.